Priya runs the monitoring stack for a travel-booking company. One dashboard tracks outbound HTTP calls and another tracks language-model calls, and she expected to write separate logging so that Claude traffic would show up on both.

The OpenTelemetry tracing in the Anthropic Python SDK (the `anthropic` package) already labels each call for both views. The SDK emits a span, a timed step with key-value attributes, for every request it sends. A Messages API span carries `gen_ai.operation.name=chat` and `gen_ai.provider.name=anthropic`, the GenAI-convention markers that backends use to recognize an LLM call. The same span holds standard HTTP client attributes: `http.request.method`, `http.route`, `http.response.status_code`, `url.full`, and the other `url.*` and `server.*` attributes. Her generic HTTP dashboard can read those, for example `http.route = /v1/messages` with status `200`. The tracing is in beta, so span names and attributes can change between versions.